A QA lead is turning the Model Context Protocol (MCP) specification, version 2026-07-28, into a test checklist. She has highlighted every "must" and "should" she could find and is unsure whether they all carry the same formal weight.

Capitalization decides it. The MCP specification gives special meaning to these key words: "MUST", "MUST NOT", "REQUIRED", "SHALL", "SHALL NOT", "SHOULD", "SHOULD NOT", "RECOMMENDED", "NOT RECOMMENDED", "MAY" and "OPTIONAL". They are interpreted as described in BCP 14, which is made up of RFC 2119 and RFC 8174. That interpretation applies when, and only when, the word is written entirely in capital letters. So she sorts her checklist by the all-caps terms, reads each according to BCP 14, and does not assign the BCP 14 meaning to lowercase occurrences of the same words.